**Notification Logging hook pattern**

Notification Logging, Pattern 4 in the hook patterns reference of Anthropic's plugin-dev plugin for Claude Code, logs all notifications for audit or analysis. It registers a command-type hook on the Notification event with matcher "*", and the command runs a script called log-notification.sh. The pattern is used for tracking user notifications or for integration with external logging systems.

```json
{
  "Notification": [
    {
      "matcher": "*",
      "hooks": [
        {
          "type": "command",
          "command": "bash ${CLAUDE_PLUGIN_ROOT}/scripts/log-notification.sh"
        }
      ]
    }
  ]
}
```